**New to this: can our security service look at uploads before Claude's products save them, and does it get the actual document?**

For some uploads, yes. Inference hooks, a Claude Enterprise feature, include file checks in beta, which cover only certain uploads on claude.ai. With **Check files** on, the `file` event fires for a covered file before it is stored. Your AI security server, the HTTPS service that returns allow or deny verdicts, decides what happens, and a refused upload is not stored.

The payload your server receives, called a file frame, carries the file's metadata and its sensitivity labels. The complete file is included only when an Owner has enabled **Send file content**.